A developer at a tutoring company is building a phone app in React Native, and each tutor should be able to open a Zoom session as its host from inside the app. She wants to know what the call looks like in code.

The partner-built Zoom plugin in Anthropic's knowledge-work-plugins GitHub repository has a start-meeting example for the React Native Meeting SDK. It imports the `useZoom` hook from `@zoom/meetingsdk-react-native`, takes an instance from the hook, and awaits `startMeeting` with three fields:

```tsx
import { useZoom } from '@zoom/meetingsdk-react-native';

const zoom = useZoom();

await zoom.startMeeting({
  userName: 'host-name',
  meetingNumber: '123456789',
  zoomAccessToken: '<ZAK>',
});
```

The strings `'host-name'`, `'123456789'` and `'<ZAK>'` are placeholders. Her app supplies the tutor's name as `userName`, the number of the session as `meetingNumber`, and a real ZAK as `zoomAccessToken`.